Asynchronous processing means that requests and their responses must be kept on a server between submission and retrieval. On Claude Platform, batch data can be held this way for as long as 29 days from batch creation. That storage requirement is why zero data retention, abbreviated ZDR, does not cover the Message Batches API, and why the `/v1/messages/batches` endpoint carries the ZDR status "Not eligible".